A greeting-card printer still fills in verses with a Ruby script built on Claude's older prompt-and-continuation interface. The owner wants to upgrade the SDK and try a newer model.

That older interface is the legacy Text Completions API, and both goals rule it out. With Claude API version `2026-10-21` it is removed from the Ruby, TypeScript, Go and Java SDKs and from the `ant` CLI. Newer models and features don't support it either. The replacement is the Messages API, which takes a list of messages, each with a role and content. The request looks like this over HTTP:

```bash
curl https://api.anthropic.com/v1/messages \
  -H "x-api-key: $ANTHROPIC_API_KEY" \
  -H "anthropic-version: 2026-10-21" \
  -H "content-type: application/json" \
  -d '{
    "model": "claude-opus-5-6",
    "max_tokens": 1024,
    "messages": [{"role": "user", "content": "Write a four-line birthday verse."}]
  }'
```

The script's prompt text becomes the `content` of a `user` message.